# Troubleshooting: a Claude Code ConfigChange audit log has gaps

**Setup.** A project logs configuration changes for security auditing with a `ConfigChange` command hook. `ConfigChange` is the Claude Code event that fires when a configuration file changes during a session, and this entry has no matcher to limit it to one kind of file:

```json
{
  "hooks": {
    "ConfigChange": [
      {
        "hooks": [
          {
            "type": "command",
            "command": "${CLAUDE_PROJECT_DIR}/.claude/hooks/audit-config-change.sh",
            "args": []
          }
        ]
      }
    ]
  }
}
```

The entry is correct, yet some changes never reach the log.

**Symptom: a permission rule or model choice was saved and nothing was logged.** Rules and settings saved with **Yes, and don't ask again**, `/permissions`, or `/model` take effect without running the hooks in the session that saved them. The hooks do run in another open session that loads the same file.

**Symptom: an administrator updated policy and no entry appeared.** Claude Code doesn't run `ConfigChange` hooks when server-managed settings arrive or refresh. Updates to macOS managed preferences and to Windows registry policy also take effect without them.

**Symptom: on WSL, a Windows-side managed settings file changed unnoticed.** With `wslInheritsWindowsSettings`, Claude Code picks up that file on its policy poll and skips the hooks.

**Symptom: a Git branch switch changed many skill files but produced one entry.** Skill, command, or agent files that change together can share a single hook run. The `file_path` input field then holds one of those files or their containing folder, so the entry may not identify each modified file.

All four are expected behavior. Editing the hook entry doesn't close these gaps.